An on-call engineer at a ticketing startup has a file ID from a chat message's `files` array and a terminal. A teammate wants the dashboard mockup behind that ID, and no script exists yet.

One curl command against the Compliance API's Download file content endpoint fetches it, given a Claude Enterprise Compliance Access Key with `read:compliance_user_data`:

```bash
curl --fail-with-body -sS \
  "https://api.anthropic.com/v1/compliance/apps/chats/files/<file_id>/content" \
  -H "x-api-key: $ANTHROPIC_COMPLIANCE_ACCESS_KEY" \
  -H "anthropic-version: 2026-10-21" \
  --output "dashboard_mockup_v1.pdf"
```

The engineer supplies the output name by hand. The server sends the name in the `filename*` form of `Content-Disposition`, and curl's `-J` (`--remote-header-name`) option, which normally saves under the header's name, doesn't read that form. An Admin API key (`sk-ant-admin01-...`) gets 403 Forbidden on this endpoint.